**My understanding is that seeing breakout rooms in the Zoom Meeting SDK's web UI doesn't mean my code can create or open them. Am I reading that correctly?**

You are. The Component View breakout rooms reference in the partner-built Zoom plugin, in Anthropic's `knowledge-work-plugins` repository, describes breakout rooms as a host-controlled feature. It says that even when the SDK UI supports breakout rooms, creating, opening or closing them programmatically often requires three things. The user needs the correct role, meaning host or co-host. The meeting needs breakout rooms enabled. The view type in use, either Client View (`ZoomMtg`) or Component View (`ZoomMtgEmbedded`), needs supported APIs for the operation. Check all three before planning automation around the feature.